**I need to remove a floor map in Zoom Workspaces, so I went looking for a delete scope for locations and couldn't find one. What am I missing?**

Deleting a floor map uses a write scope. The Zoom plugin's granular-scopes reference, in Anthropic's knowledge-work-plugins repository, lists Delete Workspace floor map with `workspace:write:location` or `workspace:write:location:admin`. That same pair is given for Add or Update a Workspace floor map, so one scope is listed for adding, updating and deleting. Retrieval is separate: Get a workspace location floor map uses `workspace:read:location` or `workspace:read:location:admin`. All three floor-map endpoints use `location` as the resource name.